# Side by side: what admin APIs reach in Claude Console and Claude Enterprise

Two of Anthropic's administration APIs have a reach that changes with the organization type. A Claude Console organization is used to build with the Claude API. A Claude Enterprise organization is used for Claude apps such as claude.ai.

| Object | Claude Console | Claude Enterprise |
|---|---|---|
| Members | Admin API | Admin API (User management) |
| Workspaces | Admin API | Not applicable |
| Developer API keys | Admin API | Not applicable |
| Groups | Not applicable | Admin API (User management) |
| Activity records | Compliance API | Compliance API |
| Chats and files | Not applicable | Compliance API |

"Not applicable" means that the object falls outside the scope stated for that API in that organization type.

## Reading the Admin API rows

Only the members row is filled in both columns. After members, a Console administrator's code works with workspaces, where requests to Claude run, and with Developer API keys, which call Claude. An Enterprise administrator's code works with groups, which connect members to custom roles. User management is the name for handling a Claude Enterprise organization's members and groups from code, and the Admin API is what it uses.

## Reading the Compliance API rows

Activity records can be read in either organization type, while reading chats and files is an addition for Claude Enterprise. In Claude Console, a Console Admin API key can read activity records if it was created after the Compliance API was turned on. Where a company has a parent organization holding linked organizations, the Compliance API is turned on once for the parent and applies to every linked organization.